The Claude agent that writes daily surf reports for a coastal forecast site is updated by one person, who runs a throwaway script from her laptop. When she goes on holiday, nobody can change the agent or see how it is set up.

Agents and environments are relatively static resources, and defining, configuring and debugging them is control-plane work that suits the Anthropic CLI, `ant`. The team keeps them as files in the repository: `agents/`, `environments/` and `claude-lock.json`. After an edit, one command syncs those files with the Claude API:

```sh
ant apply
```

Any teammate can run it by hand, or CI can run it once per deploy, and the results can be inspected from a terminal. The daily report runs are sessions, which are dynamic, so the site's application code keeps creating them through the SDK.